**Which operations gained errors on 2026-12-09 in the Anthropic C# SDK**

Creating or updating a workspace gained the error `baa_confirmation_required` in the Anthropic C# SDK release of 2026-12-09. Updating compliance settings gained `compliance_api_in_use`, and messages gained `inference_geo_required`. Two media codes appeared, `media_download_failed` and `media_processing_failed`, along with `linked_billing_required`. JSON value limits and document text limits received error codes of their own. That release was version 13.19.0.